# Decision guide: references or coordinates in browser use

Claude's browser use tool (`browser_toolset_20260801`) can point at page content in two ways. A reference is a tag such as `ref_2` that `read_page` or `find` attached to an element. A coordinate is an `x`, `y` position in viewport pixels. Supported models such as `claude-opus-5-5` use both and switch according to what the page exposes. Your prompt and the results your executor returns influence which one gets chosen.

**Does the page have a usable accessibility tree?** Steer toward references. Layout shifts and reflows make pixel positions fragile, while a reference survives them. References also let the model operate controls that are awkward to hit with a pointer.

**Is the content missing from the tree?** Coordinates are the fallback. Canvas-rendered interfaces, embedded video, remote-desktop surfaces, heavily virtualized lists and elements inside cross-origin iframes often have no useful node. The model looks with `screenshot` and `zoom`, then clicks by position, and your executor works out which frame the point falls in.

**Does the member allow a choice?** Some don't.

| Target accepted | Members |
| --- | --- |
| Either | `left_click`, `right_click`, `middle_click`, `double_click`, `triple_click`, `hover` |
| Coordinate only | `left_click_drag` (both `from` and `target`), `left_mouse_down`, `left_mouse_up`, `mouse_move`, `scroll` |
| Reference only | `scroll_to`, `form_input`, `file_upload` |

**Which observation should come first?** Read the tree before taking a screenshot. For a typical page, a tree read often uses fewer input tokens than an image, and it yields references that are ready to act on. On a large page, narrow it: `read_page` with `filter: "interactive"`, or with the `ref` of a container, returns a focused subtree. Choose a screenshot when the question concerns visual layout, images or rendering state.